The `tools:` array of Apple's `LanguageModelSession` works unchanged when the session's model is Claude, supplied by the beta Claude for Foundation Models Swift package. Conform your types to the framework's `Tool` protocol and hand instances to the session. These are client-side tools: the framework executes them on the device whenever Claude calls them.

```swift
let session = LanguageModelSession(model: model, tools: [FindRestaurantsTool()])
```